Two values go into a reply to a custom tool call in Claude Managed Agents: the id of the `agent.custom_tool_use` event, such as `"sevt_abc123"`, and the tool's output text, such as `"All 42 tests passed."`. The Anthropic Java SDK packs them into `BetaManagedAgentsUserCustomToolResultEventParams`, a beta class in the package `com.anthropic.models.beta.sessions.events`.

```java
client.beta().sessions().events().send(session.id(), EventSendParams.builder()
    .addEvent(BetaManagedAgentsUserCustomToolResultEventParams.builder()
        .customToolUseId("sevt_abc123") // the agent.custom_tool_use event's id
        .addTextContent("All 42 tests passed.")
        .build())
    .build());
```

Calls evaluated as `deny` are an exception: they receive no such reply and their tool is not run.